`sampling.tools` is the Model Context Protocol (MCP) client capability that signals support for tool use in sampling, the feature through which servers request language model generations via clients. It binds both sides. A client **MUST** declare it in order to receive tool-enabled sampling requests, and a server **MUST NOT** send tool-enabled sampling requests to a client that has not declared it. Sampling is deprecated as of protocol version `2026-07-28`.